**Five mistaken beliefs about MCP tunnels, corrected**

Each belief below can send a Claude Enterprise MCP tunnel investigation in the wrong direction. The tunnel client is the component whose connection must be up, and `doctor` is its diagnostic command.

*"The page says Ready, so the stack is connected."* **Ready** in claude.ai doesn't report the tunnel client's connection. When adding a connector fails or its tools don't appear, check that connection directly, ahead of everything else.

*"A clean `doctor` run clears the tunnel client."* All checks pass in two situations where the client still can't connect: the tunnel is at capacity, or the log shows `exceeds limit 100`. On Helm, a new pod that is `Running` and not Ready should be examined both for a connection failure and for capacity.

*"A failed TLS check is always the firewall."* It depends on the network. With a forward proxy that intercepts TLS, the fix for `certificate signed by unknown authority` applies. The firewall is the place to look when there is no such proxy.

*"After a failed Helm install, wiping the namespace is harmless."* The `mcp-tunnel` Secret can hold a certificate authority (CA) that the tunnel already has. Leave both the Secret and its namespace in place.

*"The same steps work for every tunnel."* Research preview tunnels are an exception on releases before 3.0.0. For those, follow the upgrade from research preview or contact your Anthropic account team. An Owner or Primary Owner can identify such a tunnel by opening it from **Organization settings > Tunnels**: its page carries a **Beta** badge or **Beta token**, or has no **Connect tokens** section.